**Q: At my company every dashboard request sits in the engineering queue forever, and we end up living in spreadsheets. What problem does Spring.new say it's tackling?**

Spring.new, an app-building platform that uses Claude on Google Cloud's Vertex AI, targets that backlog for internal tools. Anthropic's customer story gives three examples: marketing needs dashboards, sales wants lead management systems, and operations require workflow automation. Each request joins the development backlog and competes with dozens of other "urgent" requests. The story says most go without needed tools or cobble together spreadsheet workarounds. CEO Amitay Gilboa described the gap this way: "Business teams want their tool by end of day, then R&D tells them it takes three months."